Before Claude can build slide outlines and speaker notes from a study, it needs three things from the user: the paper itself, any data files from the research, and the rubric for the assignment. Dragging those files into the chat box area of Claude.ai uploads them. The alternative is the (+) button in the chat bar, which lets the user browse for them. Claude Academy's "Turn research into presentations" use case lists these uploads as required context.